**Three layers of the Zoho Analytics plugin for Claude, from protocol to user**

The Claude marketplace listing for the Zoho Analytics plugin can be read as describing three layers: a protocol, a server that implements the protocol, and the tasks a person carries out.

*The protocol.* At the bottom is the Model Context Protocol, abbreviated MCP. The listing defines it as a standardized interface, one that lets AI models interact with applications. That definition speaks of applications in general and is not limited to Zoho Analytics.

*The server.* The Zoho Analytics MCP Server, labeled Beta, is an implementation of that protocol. Its role, as the listing puts it, is that of a "middleware solution": it stands between AI agents on one side and Zoho Analytics on the other and bridges their connection. The listing says that the server provides "powerful data analysis capabilities through a unified interface."

*The user's tasks.* At the top is what the plugin is for. The listing presents it as a way of turning natural language into data insights and gives three uses: answering complex business questions, visualizing trends, and analyzing BI (business intelligence) data, all using Zoho Analytics.

Keeping the layers apart helps in reading the names correctly. MCP is the standard, the Zoho Analytics MCP Server is the Beta middleware built to that standard, and Zoho Analytics is both the application being connected and the name under which the plugin appears in the Claude marketplace.